**New to this: what should my system prompt say so a Managed Agents agent uses dynamic workflows sensibly?**

Draw a line between big jobs and small ones. With dynamic workflows in Claude Managed Agents (beta, `multiagent_20261001` type, not on Amazon Bedrock), the agent can write a program that runs many agents in the background, called a workflow run. Your prompt should say which tasks in your domain deserve a run and which ones the agent handles alone. A contract-review agent could use this:

```text
You review contracts. When you're asked to review more than a few contracts, start a workflow run that reads them in parallel and combines the findings. Review one or two contracts yourself, without a run.
```

Include the small-task half too. Each agent that a run uses consumes tokens, so reserve runs for work that needs them.